**Linked billing: customer agreements and settings that don't apply**

Linked billing (beta) moves the bill for Claude usage to a customer's Claude Console organization, but it leaves the requests running in the platform's organization. As a result, three things that the customer may have in place with Anthropic don't apply to linked requests: its business associate agreement (BAA), its encryption keys, and its retention settings, including zero data retention. Content is handled under the platform organization's agreement with Anthropic instead.